The release notes in the Claude Platform documentation include a system-prompts part, and the entry for Claude Fable 5.1 is filed there. Its full address is https://platform.claude.com/docs/en/release-notes/system-prompts/claude-fable-5-1. The address ends in `claude-fable-5-1`, the same string as the model's ID on the Claude API. What the entry shows is the system prompt that Claude Fable 5.1 uses on claude.ai and the Claude apps.